**`-generate-config-out` and the last steps of a Claude Tag import**

The `-generate-config-out` flag of `terraform plan` names the file that receives a generated resource block. With an `import` block in place for a Slack channel or workspace in Claude Tag (beta, Claude Enterprise organizations only), the block contains the stored settings:

```bash
terraform plan -generate-config-out=channel.tf
```

Open `channel.tf` and review what was generated, then run `terraform apply`. The `import` block can be deleted after that.